Agent Battle, subtitled "Claude plays Minecraft", is a 45-minute hands-on workshop on Claude Managed Agents. Its files live in the `agent-battle` directory of `anthropics/cwc-workshops`, Anthropic's GitHub repository of materials from its Code with Claude workshops. The README labels it a workshop demo that is not maintained and does not accept contributions. Security issues can be reported to security@anthropic.com, but Anthropic makes no commitment to fixes or timelines.

```bash
git clone https://github.com/anthropics/cwc-workshops
cd cwc-workshops/agent-battle
```